**Troubleshooting: increase requests in the Spend Limits API**

These entries cover spend limit increase requests, which Claude Enterprise members create in claude.ai to ask for a higher cap. The Spend Limits API is limited to Claude Enterprise organizations and uses an Enterprise Admin API key.

*A request no longer appears in the list.* `GET /v1/organizations/spend_limit_increase_requests` leaves out any request whose requester is no longer a member of the organization. Check membership, then check whether your `status[]` or `actor_ids[]` filter excludes the request.

*`spend_summary` is `null`.* On a pending request this field normally shows the member's current effective limit and spend so far in the period, but it might be `null` when it could not be computed. On `approved` and `denied` requests it is `null` as a matter of course.

*A second deny call returned 200.* This is intended. `POST /v1/organizations/spend_limit_increase_requests/{id}/deny` is idempotent on `denied`, so repeating it returns the existing resource.

*A deny call was rejected.* The endpoint refuses to deny a request that is already `approved`. The rejection lets automation separate a conflicting decision from a harmless retry. To see the current state, fetch the one request with `GET /v1/organizations/spend_limit_increase_requests/{id}`, which needs the `read:spend_limits` scope. With the Python SDK:

```python
client = anthropic.Anthropic()

increase_request = client.beta.organization.spend_limits.increase_requests.retrieve(
    "slir_01AbCdEfGhIjKlMnOpQrSt"
)

print(f"status: {increase_request.status}")
```

If the status is `approved`, it will stay that way, because both `approved` and `denied` are terminal.